The `amount` field on the Claude Compliance API activities `extra_usage_spend_limit_created` and `extra_usage_spend_limit_updated` gives the monthly usage credit limit in minor units, such as cents. On the created activity it is the limit that was set, and on the updated activity it is the new limit. The field is optional and may be null. Each of the two activities also has an optional, nullable boolean named `is_enabled`, which on the created activity tells whether the spend limit is enabled.